**Q: The site hosting copies of our photos is run out of another country. Will the takedown skill in Anthropic's claude-for-legal repo just draft a DMCA notice anyway?**

It is written to raise a flag first. The takedown skill (`/ip-legal:takedown`), part of the ip-legal plugin, assumes that DMCA §512 is US federal law and that it runs against service providers subject to US jurisdiction. Its instructions tell Claude to flag any case where the service provider, the content or the infringer sits outside US jurisdiction. The reason it gives is that a US DMCA notice may be the wrong instrument for the situation, or may need to be paired with a notice under the local regime.